**Q: We've been working through some of the longer-term security projects Anthropic recommended and have opinions about what's going well and what isn't. Is there somewhere to send that?**

There are two routes. In its December 18, 2026 article "Seven security projects for defenders to start now," by Cybersecurity Lead Michael Moore, Anthropic invited defenders to contact their account team or to write to cyber-defenders@anthropic.com. Anthropic said it wanted to hear what organizations have tried, what has and hasn't worked, and where they still need support. The article follows the first post in Anthropic's series Giving defenders the advantage, which covered six steps defenders can take right away to find and close security gaps.